**`always_ask` as the fallback policy in `default_config`**

`permission_policy` inside `default_config` covers any tool that lacks a policy of its own. In this Python toolset for a Claude Managed Agents (beta) support agent, the fallback is `always_ask`, which holds each call for approval, so a tool enabled later without a policy waits for approval. Three tools are on. `write` and `web_fetch` use `auto`, where the server allows, denies or pauses each call. That is enough because a customer's ticket can lead them only to change sandbox files or open help center pages.

```python
{
    "type": "agent_toolset_20260401",
    "default_config": {
        "enabled": False,
        "permission_policy": {"type": "always_ask"},
    },
    "configs": [
        {"name": "read", "enabled": True,
         "permission_policy": {"type": "always_allow"}},
        {"name": "write", "enabled": True,
         "permission_policy": {"type": "auto"}},
        {"name": "web_fetch", "enabled": True,
         "allowed_domains": ["help.example.com"],
         "permission_policy": {"type": "auto"}},
    ],
}
```